Async tools on the Claude Messages API come with an ordering risk: a call answered with `status: "running"` doesn't stop Claude from making further calls. On Claude Opus 4.8 and newer models, which support the feature, Claude can therefore reach for a risky tool, like a payment or a deploy, while the approval or check meant to precede it is still pending. Put the requirement in your application's code. How Claude interprets a tool result is not something to depend on for that step.